The disk is full on a restaurant's menu website server. Claude had asked, in one turn, to save the updated menu with `write_file` and then publish it. The developer's code runs the batch sequentially, sensibly skips publishing after the save fails, and plans to report only the save error.

The Claude API expects a `tool_result` for every `tool_use` block (tool call) in the turn, including any that the developer chooses not to run. A skipped call gets `"is_error": true` and a brief explanation:

```json
{
  "type": "tool_result",
  "tool_use_id": "toolu_02",
  "is_error": true,
  "content": "Not executed: the preceding write_file call failed."
}
```

Here `toolu_02` is the `id` of the publish call. This block goes in the next user message together with the result of the failed save.